**Q: What happens if I give inconsistent answers during the legal-clinic cold-start interview?**

The `cold-start-interview` skill (legal-clinic plugin, anthropics/claude-for-legal) tells Claude to re-read every captured answer in order before writing the practice profile, the clinic's saved context, to the plugin config. The re-read looks for three problems:

1. **Contradictions**, such as choosing "formal review queue" but describing review as "lighter-touch, through case rounds." Claude is to surface both and ask which governs.
2. **Drifted specifics**, meaning names, court references or dates that changed along the way. Final values get confirmed.
3. **Skipped gaps**, such as practice areas without templates, a supervision style with unpopulated flag triggers, or a handbook promised but not uploaded. Claude is to offer to complete these now rather than leave them for a re-run with `--redo`.